Mounting a session's memory stores inside a self-hosted Claude Managed Agents sandbox depends on a credential that travels with each claimed work item. A drain loop that forgets to forward it breaks those sessions at the moment of claiming, so forward it on every call to the item handler. In Go it goes into `HandleItemOptions` as `WorkSecret: item.Secret`. TypeScript's `handleItem` takes `workSecret: work.secret`, and Python's `handle_item` takes `work_secret=work.secret`.